A QA tester at a wireless-network assessment app is scripting a manual test of the handoff to Anthropic and needs the expected result for each screen.

The handoff uses an enrollment link, which opens Anthropic's Verification Portal so an end customer can link their Claude Platform user profile to their organization. After login, the expected results are:

1. The portal shows the name of the app maker's Anthropic organization and the user profile's ID.
2. A card titled **Link your partner profile** names the platform, the profile ID, the customer's organization and when the invitation expires.
3. **Skip for now** continues to the portal without linking.
4. **Link profile** accepts, and the portal confirms with **Profile linked**.

The customer then stays in the portal, where they can view and apply for programs available to their organization. The test account must be an admin or owner to link.